A tool for geology consultants turns field notes into a finished report through many steps of research. On Claude Opus 5.6, the developer's evals still fall short even at `max` effort, the parameter that trades intelligence for speed and cost.

That result is the signal to move to the Fable line, whose latest model is Claude Fable 5.2 (`claude-fable-5-2`). It's Anthropic's most capable model open to all customers, built for demanding reasoning and long-horizon agentic work.

Before switching, the developer should open "What's new in Claude Fable 5.2" (https://platform.claude.com/docs/en/models/fable-5-2/whats-new-fable-5-2), which documents three things: breaking changes, feature support and pricing. The first two show whether existing code needs edits, and the third informs the budget. An organization with a zero data retention arrangement should also check the model's data retention requirements before using it.